**Consistent handoff briefs across an on-call rotation**

A rotation works better when every engineer hands off the same kind of brief, built from the same channels, status labels and template. In Claude Cowork, those three things can live inside a skill that the team shares. One engineer customizes the Engineering plugin's `/standup` skill until it holds the channel list, the status labels and the team's handoff template, then shares it with teammates in the rotation.